**Custom tool calls split a Managed Agents trace into two turns**

*I assumed my custom tool would run inside the agent's turn span, the way bash does. Instead the turn stops early and a second one appears. Did the session fail?*

No, that is the normal shape in OpenTelemetry traces of Claude Managed Agents. The API runs `bash` itself, so its span sits inside the turn. A custom tool runs in your application. When the model asks for one, the `anthropic.session.turn` span ends with the stop reason `requires_action`. The Anthropic SDK's session tool runner then runs the tool, shown for a tool named `list_issues` as `anthropic.custom_tool_use list_issues`. It sends the result by calling `sessions.events.send`, and that request starts a new `anthropic.session.turn` span with the tool result.